`apierr.StatusCode` and `apierr.Type()` are alternative keys for branching on a Claude API error in the Go SDK. Each is available after `errors.As` unwraps the `*anthropic.Error`. The field is the numeric HTTP status, while the method returns the API error type name, such as `"overloaded_error"`.

```go
var apierr *anthropic.Error
if errors.As(err, &apierr) {
    switch apierr.Type() {
    case "rate_limit_error":
        // 429
    case "overloaded_error":
        // 529
    }
}
```